Marcus, a marketing designer, keeps his mockups on an outside website and wants each Jira Cloud ticket to point to the right page there, with a title and a small icon.

Jira handles external web links as remote links. The jira-api skill in Anthropic's claude-tag-plugins repository lists `/rest/api/3/issue/{keyOrId}/remotelink` for them: `GET` lists an issue's remote links and `POST` adds one. The body wraps everything in an `object` with `url`, `title`, `summary` and an `icon` whose `url16x16` holds the icon's address:

```
POST /rest/api/3/issue/PROJ-99/remotelink
{"object":{"url":"https://...","title":"Landing page mockup","summary":"Second draft","icon":{"url16x16":"https://..."}}}
```

When the mockup moves, he uses the single-link path `/rest/api/3/issue/{keyOrId}/remotelink/{id}`, where `GET` reads the link, `PUT` updates it and `DELETE` removes it.